**Two paused workflow runs, one budget increase**

Picture a Claude Managed Agents session (beta) holding two paused workflow runs. An interrupt stopped the first, and reaching the budget stopped the second. You raise the budget above the list cost consumed so far. Only the second run gets going again, while the interrupted one stays where it was. Removing the budget has the same outcome. The session announces every run released from a budget pause with its own `workflow_run.status_running` event.